A maintenance planner is mapping repair tickets into the plant's shared workbook. His system titles the ticket number "work order," and he is about to reuse that heading. He has also seen part numbers lose their revision during clean-up and asks where it goes.

The consolidated dataset contract of the claude-for-manufacturing plugin covers both points. On the `maintenance_work_orders` tab the ticket number goes in `maintenance_wo`, a required string column that is never named `work_order`. Production work orders have their own key, `production_wo`.

The revision is kept in `part_revision`, a string or null that the contract marks "Degrades." The `data-consolidate` skill normalizes keys through a documented ladder of steps called rungs, and when rung 5 strips the revision, `part_revision` preserves it.